An agent on the Claude API that finishes after a few turns with small tool results gains nothing from mechanisms that clear, summarize, prune or delegate its history; they never fire, and building them adds only overhead. The picture changes when profiling reveals a deep loop in which large tool results pile up turn after turn. That workload is the one suited to context editing, compaction, client-side pruning and subagents, known together as agent-loop hygiene levers.